A procurement specialist is preparing a vendor comparison, and her committee has asked for results from named companies, since averages don't tell them who actually benefited or how.

For Attention, the platform of AI sales agents that uses Claude as its reasoning engine, Anthropic's case study names two customers with specific outcomes. Abridge, an AI healthcare company, saw a 5x improvement in coaching efficiency. Engine's go-to-market team collectively saved over 250 hours per week, a total for the team as a whole and not a figure for each person. The two results measure different things, so they belong in separate rows of her comparison: one concerns coaching and the other concerns hours saved. The case study says that results like these depend on the reasoning layer being good enough that sales teams trust it in live deals.